Neither Google nor Anthropic gets access to your content just because you record prompts and completions on Claude Models on Google Cloud (Google managed). Anthropic's access comes from a separate setting, data sharing, which covers Claude Opus 5.6 prompts and responses. If that setting is on and you want it kept on while editing logs, the `setPublisherModelConfig` request needs `updateMask` set to `loggingConfig`. The recording itself is done by the request-response logging service of Agent Platform.